**Q: Routine for opening and closing Claude Code sessions on an MVP?**

Anthropic's "The Founder's Playbook: Building an AI-Native Startup" recommends starting each session by revisiting your scope document and giving the model your CLAUDE.md file, the markdown document that holds the project's architectural context. A simple session template helps: it includes that context document, the specific task for the session, and any constraints or patterns to observe.

At the end, add a brief log entry to the context document covering what was built, what decisions were made, and what assumptions the session introduced. The guide calls five minutes of documentation per session cheap insurance against architectural drift that compounds into an unmanageable codebase.